**Troubleshooting a Claude Managed Agents client: missing first events and leftover files**

These entries cover TypeScript clients that drive a Claude Managed Agents session through `client.beta`.

**Symptom: the beginning of the agent's output is sometimes absent.**

Check whether the client sends its opening `user.message` before it opens the session's event stream. In that order the agent may handle the message and emit events before anything is listening. Reverse the calls so the stream is always attached first.

```ts
const stream = await client.beta.sessions.events.stream(session.id)
await client.beta.sessions.events.send(session.id, {
  events: [{ type: 'user.message', content: [{ type: 'text', text: 'Hello' }] }],
})
for await (const event of stream) { /* ... */ }
```

**Symptom: a lookup that matches the mounted resource against the uploaded file's ID finds nothing.**

Suppose `uploaded` is the result of `client.beta.files.upload({ file })` and `session` was created with that file in its `resources`. A comparison such as `session.resources[0].file_id === uploaded.id` will be false. Session creation copies the file, and the session-scoped copy gets an ID of its own. Nothing has gone wrong with the mount; the comparison rests on a wrong assumption and should be dropped.

**Symptom: uploaded files are still there after their sessions are gone.**

Only the session-scoped copy is garbage-collected along with the session. The file you originally uploaded persists until you remove it yourself with `files.delete(uploaded.id)`. If the leftovers are unwanted, add that call to your cleanup path and give it the upload's ID. If you want to keep the originals, no action is required.